After an HR product's agent delivers an onboarding handbook that passed its checklist, managers often come back with follow-ups. Some ask why a chapter was ordered a certain way, and others want a matching first-week schedule. The developer has been opening a fresh session and pasting the handbook in.

With Claude Managed Agents (beta, header `managed-agents-2026-04-01`), the original session stays usable. The handbook was produced as an outcome, a described result that a grader evaluates against a rubric. Once the final evaluation has ended, the session retains the history of that outcome and can go either of two ways. The manager's question can be handled by continuing it as a conversational session. The schedule, which needs its own quality check, can be started as a new outcome by sending another `user.define_outcome` event. Neither path requires pasting the earlier work back in.